**My loop stops unless `stop_reason` is `tool_use`. Has that always-worked rule changed now that I've added the advisor tool?**

It needs one more branch. The advisor tool (beta, header `advisor-tool-2026-03-01`) runs server-side, and a response can end with `pause_turn` while that call is pending. Append the assistant content unchanged and re-send, keeping the advisor tool and beta header. On `tool_use`, run your own tools and append their results. Anything else, such as `end_turn` or `max_tokens`, ends the loop. Anthropic's Python example also caps iterations at `MAX_TURNS = 10`:

```python
MAX_TURNS = 10

for turn in range(1, MAX_TURNS + 1):
    response = client.beta.messages.create(
        model="claude-haiku-5-5",
        max_tokens=4096,
        betas=["advisor-tool-2026-03-01"],
        tools=tools,
        messages=messages,
    )
    messages.append({"role": "assistant", "content": response.content})
    if response.stop_reason == "pause_turn":
        continue
    if response.stop_reason != "tool_use":
        break
    results = run_your_tools(response.content)  # your tool_result blocks
    if results:
        messages.append({"role": "user", "content": results})
```

A `max_tokens` exit leaves a truncated turn that needs separate handling.